Hot reload during frontend development and TypeScript execution on the backend are handled by two separate tools in Anthropic's minimal chat demo for the Claude Agent SDK. Vite provides the first, serving the React frontend in development. The second comes from tsx, which runs the backend's TypeScript. This pairing of Vite and tsx is the setup of Simple Chat App (`simple-chatapp`) in the GitHub repository anthropics/claude-agent-sdk-demos.